A plugin marketplace kept on github.com, or in a public repository on gitlab.com or bitbucket.org, can be brought into Claude. You supply the repository's URL, and for GitHub the shorthand `owner/repo` is enough. If your organization restricts marketplaces and this repository isn't allowed, Claude rejects it, so ask an Owner about permitted sources. To enter the address, open the Plugins tab in Customize, click "Add," select "Add marketplace," and choose Add from a repository.